**What is the `JSON` field my editor keeps suggesting?**

*Autocomplete shows `.JSON` on every response type in the Anthropic Go SDK. It isn't a property in the API's output, so what is it for?*

It's metadata that the SDK attaches to each response struct, and it carries the tag `json:"-"`. Inside is one `respjson.Field` for each property of the struct, plus an `ExtraFields` map for response properties that the struct doesn't define. An illustrative type looks like this:

```go
type Animal struct {
	Name   string `json:"name" api:"nullable"`
	Owners int    `json:"owners"`
	Age    int    `json:"age"`
	JSON   struct {
		Name        respjson.Field
		Owners      respjson.Field
		Age         respjson.Field
		ExtraFields map[string]respjson.Field
	} `json:"-"`
}
```

A `respjson.Field` gives you two methods. `.Valid()` reports whether the property was present, non-`null` and unmarshaled successfully, and `.Raw()` returns its raw JSON text.